**Reusing one desktop tool from another**

Sometimes the implementation of one computer toolset tool wants another tool's behavior, such as the code behind `left_click` or `screenshot`. In an Anthropic TypeScript SDK driver that extends the beta class `BetaAbstractComputerToolset20260801`, the correct route is an ordinary method call on `this`. The route to avoid is a nested call that ends up waiting on itself, which is what happens when a tool invokes `run` or `toolResult`.